**Q: Say I've booked through AUTONOMAD and I'm already halfway through my vacation when my flight gets moved. Will Claude let me know, and can I just tell it to fix things?**

AUTONOMAD's listing in the Claude marketplace treats those as two separate things. Once your trip is booked, Claude can tell you what changed on it, and a moved flight is the listing's own example. Getting Claude to act on the change takes an extra step: you need to add AUTONOMAD's Trip Concierge. With Trip Concierge added, the listing says you can ask Claude to rebook or cancel, and that holds even mid-trip.